Anthropic has informed an aviation training-manual platform that its clients will deal with Anthropic themselves for approval. The backlog still contains tickets for importing an approved-customer list, building a marking button, and staffing an in-house case review queue.

Those tickets no longer apply. On Claude Platform, when Anthropic tells a platform that its customers apply directly for Enterprise Frontier Safeguards (EFS), the platform doesn't get the eligibility list and doesn't mark customers. Each customer must hold their own bucket and key, and each reviews their own Safety Cases. The platform follows the steps for onboarding a customer who applies to Anthropic.

Zero data retention (ZDR) changes in the same way. Rather than checking which end customers are eligible and marking them, this platform follows the process for letting end customers apply for ZDR.